**What needs an accepted trust dialog in Claude Code 2.1.238, even under `claude -p`**

Accepting a folder's trust dialog became a precondition for certain MCP configuration in Claude Code on August 20, 2026, and running non-interactively with `claude -p` did not bypass it. Version 2.1.238 applied the condition to two things. One was inline MCP servers in agent files, whether those files came from the project or from `--add-dir`. The other was an MCP `headersHelper` placed in a project `.mcp.json`.